# Architecture decision record: a default beta for our fallback credit gateway

**Context.** Our gateway forwards requests to Claude on several platforms and retries refusals on a fallback model. Fallback credit (beta) returns a token in `stop_details.fallback_credit_token` that the retry redeems. It is available on the Claude API, Amazon Bedrock including bedrock-runtime, Claude Platform on AWS, Microsoft Foundry, and Claude Models on Google Cloud in both managed forms. The first request and the retry must each carry one of four betas, and they may carry different ones.

**Decision.** The gateway sends `fallback-credit-2026-07-01` by default.

**Reasons.**
- All four betas add the token fields, but this one alone offers the object form and the `usage.fallback_credit` outcome. `fallback-credit-2026-06-01`, `server-side-fallback-2026-06-01` and `server-side-fallback-2026-07-01` lack both.
- `server-side-fallback-2026-07-01` can't be a universal default, because Amazon Bedrock and Claude Models on Google Cloud (Google managed) answer it with a 400 error.

**What we give up.** A token from a `server-side-fallback-2026-07-01` request lets the retry delete `thinking`, `output_config.effort` or `output_config.task_budget` when the fallback model rejects the value, by removal and never by substitution. With our default, a rejected setting other than effort or speed means no valid retry exists, so the gateway retries without the token.

**Consequences.**
- Amazon Bedrock and Google managed Claude Models on Google Cloud have no workspaces. Tokens there are tied to the caller identity, so the gateway retries under the identity that made the refused call.
- Credit is expected only from `claude-opus-5-6`, `claude-opus-5-5`, `claude-opus-5`, `claude-sonnet-5-6`, `claude-sonnet-5-5`, `claude-fable-5-2`, `claude-fable-5-1`, `claude-fable-5`, `claude-mythos-5-2` and `claude-mythos-5-1`. A model without support refuses with `null` in `fallback_credit_token` and in `fallback_has_prefill_claim`.